Flags for joining a meeting and flags for starting one are handled on Android by the React Native wrapper around the Zoom Meeting SDK, which maps many of them. The names involved are `JoinMeetingOptions` and `StartMeetingOptions`. The partner-built Zoom plugin in anthropics/knowledge-work-plugins reports this as an observation in its React Native Meeting SDK Android setup notes, without claiming that every flag is mapped.